**Post-incident review: the weekly summaries that disappeared without an alert**

*Setting.* A Claude Enterprise organization reads session transcripts through the Claude Compliance API, using a Compliance Access Key with the `read:compliance_user_data` scope. A session is one conversation with Claude, and its transcript holds the prompts, responses, tool calls, and tool results.

*What happened.* An analyst had a Cowork scheduled task that produced a weekly summary in the cloud. Its runs appeared in the remote session list, which is where the Compliance API returns cloud runs of Cowork scheduled tasks. The team planned to download the transcripts at the end of the quarter. The analyst deleted the task a month earlier, and the sessions that its runs had started were deleted with it.

*Why no alert fired.* The team's monitor watched the Compliance API Activity Feed. That feed has no record of a user creating, editing, or deleting a scheduled task, and it is also silent about the session deletions that follow a task's removal.

*Why polling the task was not an option.* The Compliance API cannot list scheduled tasks or retrieve one, so the monitor had no task record to check. It cannot delete one either.

*Recovery.* Nothing could be restored through the Compliance API. The remote session endpoints stop returning a session once it is deleted.

*Corrective actions.*

1. Replace the quarterly download with an export that runs on a regular schedule and covers every transcript that must be kept, because a user can delete a task at any time.
2. Stop reading a quiet Activity Feed as evidence that scheduled task sessions still exist.